# Troubleshooting: List Bundle Domains returns HTTP 403

**Symptom.** A request to List Bundle Domains, the beta Claude API organization endpoint that lists the hosts a Claude Tag Bundle allows or blocks, fails with status 403.

**Find the specific code.** The status alone does not tell the endpoint's own errors apart, because all four of them use 403. The distinguishing value sits in the response body at `error.details.error_code`. It can be one of these:

| `error.details.error_code` | HTTP status |
|---|---|
| `api_key_scope_missing` | 403 |
| `claude_tag_writes_not_enabled` | 403 |
| `compliance_configuration_restricted` | 403 |
| `organization_level_scoped_api_key_required` | 403 |

These four are not the only possible failures. Like any Claude API method, List Bundle Domains can also return the API's general HTTP errors.

**Reproduce the failure with a plain request.** Running the documented curl call takes your own client code out of the picture and prints the response body, where the error code can be read:

```bash
curl https://api.anthropic.com/v1/organizations/claude_tag/bundles/$BUNDLE_ID/domains \
    -H 'anthropic-version: 2026-10-21' \
    -H 'anthropic-beta: experimental-claude-tag-2026-10-21' \
    -H "Authorization: Bearer $ANTHROPIC_API_KEY"
```

**Compare your headers with this call.** The API key travels in `Authorization`, after the word `Bearer`. The endpoint also accepts two optional headers: `anthropic-version`, a string, set here to `2026-10-21`, and `anthropic-beta`, an array of AnthropicBeta values, set here to `experimental-claude-tag-2026-10-21`.